**OK, so PHI can't go in the schema of a strict Claude tool. Then where is it supposed to live in the request?**

In message content, and nowhere else. For Claude API requests with strict tool use (`strict: true` on a tool definition), protected health information (PHI) should appear only in prompts and responses, where HIPAA safeguards protect it. The tool's `input_schema` should describe only the shape of the data, as this Python tool definition does:

```python
{
    "name": "lookup_record",
    "strict": True,
    "input_schema": {
        "type": "object",
        "properties": {"record_id": {"type": "string"}},
        "required": ["record_id"],
        "additionalProperties": False,
    },
}
```

The schema names a generic string field and holds no real values. Compiled schemas are cached separately and do not get the same PHI protections.